A city councillor's aide has drafted a Bluesky thread about a contested road closure. Before it goes out, she wants a second look at the limits that the office proposes on the audience for replies and quoted reposts.

The Bluesky Posts Skills plugin from Automations.app, listed in the Claude marketplace, includes `bluesky-conversation-boundary-review` for this moment. The skill reviews proposed audience boundaries for replies, threads and quote-posts, and it does so before a human publishes. It also distinguishes currently observed controls from preferences. In the aide's case, a control that has actually been observed is kept apart from a limit that the councillor would merely like to have. Since the plugin has no live integration with Bluesky and does not post, the aide takes the review into account and publishes the thread herself.